Suppose a service on Azure Container Apps already has a managed identity and now needs Anthropic to trust its Microsoft Entra tokens. Anthropic's side of Workload Identity Federation requires a federation issuer, a service account and a federation rule. There are two routes to them. You can send the values to the Admin API, or you can let the Claude Console build all three: go to `platform.claude.com/keys/workload-identity`, click **Connect workload**, and choose the tile labeled **Microsoft Entra**.